**I'm estimating effort for our EFS storage rollout. How much work is the IAM part for each deployment option?**

It depends on which option you select in the **Create in AWS** step of the **Connect storage** dialog in the Claude Console. This applies to Enterprise Frontier Safeguards (EFS, in beta) customer-owned storage on Amazon S3.

With **CloudFormation** or **Terraform**, the IAM part takes no extra run. The stack deploy or the apply that creates the bucket and its KMS key creates all the roles at the same time.

With **Your own tooling**, you build the roles. That option lists role ARNs, and you create one role per ARN, giving each the exact name that its ARN contains. Trust policies and permissions are copied from the CloudFormation template.